Gustavo, an engineering manager at a logistics company, hears that his developers' Claude Code sessions on Microsoft Foundry began in a different mode after an update, although nobody had chosen one. He wants to know why it happened and how to prevent it.

Claude Code 2.1.332 changed how certain sessions start. Terminal and VS Code sessions that were moved to Sonnet 5 or Sonnet 5.5 on Bedrock Mantle, Agent Platform and Foundry now start in auto mode if no mode is set. His developers had never set a mode, and their sessions had moved to Sonnet 5.5, so the change applied to them.

To stop it, Gustavo sets `disableAutoMode` to `"disable"`. The same setting is the answer for sessions on Bedrock Mantle and Agent Platform.